**Tracking session and thread status through Amazon Bedrock events**

Running, idle, rescheduled and terminated are the four statuses that appear in event types for a Managed Agents session on Amazon Bedrock (beta). For the session as a whole, they are `session.status_running`, `session.status_idle`, `session.status_rescheduled` and `session.status_terminated`. For an individual thread, look for `session.thread_status_running`, `session.thread_status_idle`, `session.thread_status_rescheduled` and `session.thread_status_terminated`. Errors, updates, usage and new threads have their own types in the List Events results: `session.error`, `session.updated`, `session.usage` and `session.thread_created`.